**I assumed PRs from my Claude Code scheduled task would come from some bot account. Why would my name be on them, and whose quota do the runs use?**

Both are yours. A cloud scheduled task in Claude Code (research preview, previously named a routine) belongs to your individual claude.ai account, and each run counts against that account's usage and limits. Whatever the task does through your connected GitHub identity or your connectors shows up as done by you. Its commits and pull requests carry your GitHub user. When it posts a Slack message, files a Linear ticket, or takes another connector action, it uses the account you linked for that service.